The SEO Skills plugin, made by Surendran B and listed in the Claude plugin marketplace, names seven topics in its description of its 9 SEO and Search Console skills for AI agents. According to that listing, they are settled-window comparisons, striking-distance wins, CTR (click-through rate) bleed audits, branded splits, cannibalization, 301 migrations, and H1 alignment.